`agent_toolset_20260401` is the `type` value that identifies the built-in agent toolset in Claude Managed Agents (beta `managed-agents-2026-04-01`). An entry with this type in an agent's `tools` array gives the agent that toolset. Among the tools that can be configured within it are `bash`, `web_fetch` and `web_search`.

```json
"tools": [
  {
    "type": "agent_toolset_20260401",
    "configs": [
      { "name": "web_fetch", "enabled": false },
      { "name": "web_search", "enabled": false }
    ]
  }
]
```